An ingress template at a 3D-printing shop has three blanks to fill for the new print-preparation agent: the largest request, the normal timeout, and any paths that need longer.

For the load balancer or ingress that terminates TLS in front of a self-hosted Claude Managed Agents server on Kubernetes (the `cma-server` Service), the values are these. It must accept request bodies up to 32 MiB. The default read timeout is 2 minutes. Git requests get a read timeout of 10 minutes, applied to paths that match this pattern:

```
^/cma-[a-z]+/git/
```

One exception concerns size. If the shop sends model files through the Files API, uploads need limits higher than 32 MiB, so the body-size setting has to be raised for them.